Knowledge, metrics, relationships and synonym sets each have a domain deletion tool named for them in one Claude marketplace plugin: `delete_domain_knowledge`, `delete_domain_metric`, `delete_domain_relationship` and `delete_domain_synonym_set`. Drafts are covered by a separate pair of tools, `create_domain_draft` and `get_domain_draft`. The plugin that lists all six is WisdomAI, whose tagline is "Trustworthy answers from your governed enterprise data."